**Q: I assumed Anthropic vets every connector Claude can use. Is that right?**

No. Even inside Claude's Connectors Directory there are two kinds of listing: some connectors are verified by Anthropic, and others are community connectors. A connector that you add yourself connects Claude to an unverified service. One example is a custom connector, which you create by entering the URL of a remote Model Context Protocol (MCP) server. Claude can access such a service and perform actions within it, so the judgment about whether to trust it is yours. Connect only to servers from trusted organizations, and review the permission scopes requested during authentication.